**First custom tool in Go: what type does the request expect?**

*New to the Claude API. I've described an `add` tool with `anthropic.ToolParam`. What's the step between that and the request?*

Wrap it. The `Tools:` field of a request in the Anthropic Go SDK holds `ToolUnionParam` values, a union type that covers custom tools as well as Anthropic-defined ones. A custom `ToolParam` goes into the union's `OfTool` field as a pointer, in the form `anthropic.ToolUnionParam{OfTool: &t}`:

```go
addTool := anthropic.ToolParam{
    Name:        "add",
    Description: anthropic.String("Add two integers"),
    InputSchema: anthropic.ToolInputSchemaParam{
        Properties: map[string]any{
            "a": map[string]any{"type": "integer"},
            "b": map[string]any{"type": "integer"},
        },
    },
}
tools := []anthropic.ToolUnionParam{{OfTool: &addTool}}
```

Pass the slice as `Tools: tools` in `anthropic.MessageNewParams` when you call `client.Messages.New`.